**Opening a spreadsheet, PDF or image in Claude Desktop from the operating system**

Someone holding a PDF, a spreadsheet, a PowerPoint or Word document, a text file or an image can pick Claude as the app that opens it. That option reached macOS users, and Windows users whose app was a Microsoft Store or MSIX install, on 2026-09-02. The release responsible was Claude Desktop v1.44121.1, which put Claude in the "Open with" menu for such common work files.